# Design note: handling results from marketplace repository validation

**Context.** An internal tool at a Claude Enterprise organization calls `POST /v1/organizations/plugin_marketplaces/validate_repository` (Validate Plugin Marketplace Repository in the Plugins API) to check whether a public GitHub plugin marketplace would synchronize into claude.ai. Maintainers want to compare results over time.

**Decision 1: the tool saves each response itself.** The endpoint returns a `PluginMarketplaceValidationReport`, which is not a stored object, so no later call can fetch its contents. The Compliance API activity feed does not record the validation either. Any history has to come from the tool's own copy.

**Decision 2: the whole report is kept.** A report has `type: "plugin_marketplace_validation_report"` and these fields:
- `valid`, `commit_sha`, `ref` and `total_plugin_count`
- `manifest_error` and `manifest_error_code`, for example `marketplace_sync_manifest_not_found`
- `plugin_errors`, whose entries carry `name`, `error` and an `error_code` like `marketplace_sync_plugin_missing_manifest`
- `plugin_warnings`, whose entries carry `name` and a `warnings` list; each warning has a `message` and an `error_code` like `marketplace_sync_zipball_symlink_dangling`

**Decision 3: reports and errors take separate paths.** A repository that is private, missing, or lacks the requested branch or commit still produces a report, marked `valid: false`, so it belongs with the saved reports. Error responses go elsewhere. They include the general HTTP errors and one specific to this method: status 403 with `sandbox_egress_restricted`. The tool reads that code from `error.details.error_code` in the response body, which is a different place from the `error_code` fields inside a report.